**Q: My MultiVI job ran out of memory. I suspect the ATAC matrix is too big. Is that plausible? My clusters on an earlier run also looked poor.**

Your suspicion matches the troubleshooting table in the MultiVI reference of the scvi-tools skill, from the bio-research plugin (anthropics/knowledge-work-plugins). It lists a large ATAC matrix as the cause of a memory error, and the fix is to reduce the peak count and use sparse matrices.

Poor clustering has a different cause in that table: too few features. The fix there is to increase the number of genes or top peaks. In the reference's `analyze_multiome` function, those are `n_top_genes` (highly variable genes, default 4,000) and `n_top_peaks` (default 50,000). The two fixes move the peak count in opposite directions: fewer peaks for memory, more peaks for clustering.